**New to this: we reach Claude through Microsoft Foundry. What can the Anthropic SDK trace for us there?**

*I was handed an OpenTelemetry ticket on my first week and don't know what's realistic to promise.*

You can promise Messages API tracing. On Microsoft Foundry, OpenTelemetry tracing in the Anthropic SDK is stable and available for the Messages API with all models. In practice, the SDK creates a span (a timed record of one operation) for each request, and your application's OpenTelemetry exporter delivers it to your observability platform.

Leave Managed Agents out of the promise, because it is not among the APIs listed for SDK tracing on Microsoft Foundry. The platforms that list it are the Claude API, Claude Platform on AWS, and Claude Models on Google Cloud (Anthropic managed).